When Claude can't read a Cloud Storage object in a folder with `gcloud storage`, or the JSON API can't find an object whose name contains a slash, look at the Google Cloud connection in Claude Tag's federated agent access. Both failures occur when the connection restricts paths on `storage.googleapis.com`. The workaround is to switch Claude to the Cloud Storage XML API for those objects and add the bucket's XML API path, for example `/example-reports/` (trailing slash included), to the connection's **Path prefixes**.